**Does a new GitHub token mean a new session?**

It does not. When the GitHub token that was supplied for a mounted repository has to be replaced, the Claude Managed Agents session that uses it can keep running. The developer looks up the session's repository resources, picks the one concerned, and updates its `authorization_token`. This is called rotating the token, and it is available any time after session creation, alongside listing the resources. GitHub access in Managed Agents is in beta and needs the `managed-agents-2026-04-01` header.